A conversation that is ready to go straight to Claude is what an MCP (Model Context Protocol) client gets back when it requests a prompt, which is a set of user and assistant messages defined on an MCP server. In a Python client, that conversation comes from the session's `get_prompt` call and sits in the `messages` field of the result, read as `result.messages`:

```python
result = await self.session().get_prompt(prompt_name, args)
return result.messages
```